A museum's exhibit-label assistant works through long sessions: it looks up an artifact, drafts a label, checks dates and revises, sending the same curator guidelines on every Claude API request. Its developer assumed the repeated material was being reused cheaply, yet the monthly bill suggests otherwise.

The check to run first is the cache-read share. In an agent loop with prompt caching working, most input tokens should be billed as cache reads. Each response's `usage` object holds the three numbers needed, so compare `cache_read_input_tokens` with the sum of `input_tokens` and `cache_creation_input_tokens`.

A small read count next to that sum points to two things to verify. One is whether prompt caching is engaged at all. The other is whether the prefix, the opening part of the prompt, stays the same from one request to the next.